**One apply that updates an agent and everything pointing at it**

When you edit a Claude Managed Agents agent in Terraform, the deployments and delegating agents that name it can advance in that same apply. This holds for entries in a `predefined_agents` list (the agents available to subagent delegation or workflows) and for the `agent` argument of an `anthropic_beta_deployment`. With the Anthropic Terraform provider, the technique is to set the reference's `version` to the agent resource's own `version` attribute.

```hcl
# On an anthropic_beta_deployment
agent = { agent = { id = anthropic_beta_agent.reporter.id, version = anthropic_beta_agent.reporter.version } }

# In a predefined_agents list
{ agent = { id = anthropic_beta_agent.researcher.id, version = anthropic_beta_agent.researcher.version } }
```